**Why a request with the right host can miss a Claude Tag entry**

Fitting the host alone doesn't make a request match an allow or block entry in a Claude Tag Bundle. One item per list is enough, but each list must be satisfied. An entry naming `example.com` with only `GET` and `HEAD` doesn't match a `POST` to that host. The lists are `hosts` (always required when adding an entry), `ports` (1 to 65,535), `methods` and `path_patterns`. Together they are the sendable fields of `match` in the Claude Tag API, a beta available to Claude Enterprise organizations.